**I'm new to Zoom development. My understanding is that the UI Toolkit only draws the video tiles, and I'd have to build chat and the attendee list on my own. Is that right?**

No, those pieces are already included. The Zoom plugin's pre-built video UI guide, in Anthropic's knowledge-work-plugins repository, lists four ready-made features of the Zoom Video SDK UI Toolkit beyond the media controls. Chat provides in-session messaging and supports emoji. The participants list shows users and gives the host controls such as muting or removing someone. A settings panel handles device management, quality statistics and theme selection. Reactions cover both emoji reactions and a raised hand.